**Claude Opus 4.8 compared with Claude Opus 4.7: what changed and what stayed the same**

Anthropic's changelog presents Claude Opus 4.8, whose model ID is `claude-opus-4-8`, as a step up from Claude Opus 4.7 in four areas: coding, reasoning, agentic skills and practical knowledge work. That assessment is Anthropic's own. The table sets the two models side by side on several other points.

| Item | Claude Opus 4.8 | Relation to Claude Opus 4.7 |
|---|---|---|
| Input price | $5 per million tokens | Unchanged |
| Output price | $25 per million tokens | Unchanged |
| Non-default `temperature`, `top_p` or `top_k` | 400 error | Same behavior |
| Minimum cacheable prompt length | 1,024 tokens | Lowered |

Two things carried over. Prices did not move, so a given number of input and output tokens costs the same on either model. The restriction on the sampling parameters `temperature`, `top_p` and `top_k` also carried over: Claude Opus 4.8, like Claude Opus 4.7, answers a request with a 400 error when any of the three is set to something other than its default.

One developer setting moved. The minimum cacheable prompt length, meaning the shortest prompt that qualifies for caching, dropped to 1,024 tokens with Claude Opus 4.8.

The release also came with an interface change. Anthropic added a control beside the model selector in claude.ai and Cowork, with which a user chooses how much effort Claude puts into a response. Every plan has access to it.